**Claude Code's Windows installer keeps stopping at `The process cannot access the file`. What are the exact steps to clear it?**

The installer can't write to `%USERPROFILE%\.claude\downloads`, usually because an earlier install is still going or antivirus software is scanning a half-downloaded binary there. Work through it in this order:

1. Close every other PowerShell window that is running the Claude Code installer.
2. Give any antivirus scan time to release the file.
3. Remove the downloads folder and start the installer again, in PowerShell:

```powershell
Remove-Item -Recurse -Force "$env:USERPROFILE\.claude\downloads"
irm https://claude.ai/install.ps1 | iex
```

The first line deletes the folder along with its contents, and the second runs a fresh Claude Code install.